**Where to set `OTEL_EXPORTER_OTLP_METRICS_TEMPORALITY_PREFERENCE`**

`OTEL_EXPORTER_OTLP_METRICS_TEMPORALITY_PREFERENCE`, set to `cumulative`, switches Claude Code from delta to cumulative metrics. In a Claude apps gateway deployment its location depends on the session:

- Terminal: `env` under a policy's `cli` or `code` key.
- Code tab under a `code` policy: the policy's `env`, once the conditions for `code` settings to apply are met.
- Cowork running on the user's machine: `env` in that machine's client-side managed settings.
- Code tab under a `cli` policy: `env` in the client-side managed settings of the machine running the session (over SSH, the remote host).

The last two also need `parentSettingsBehavior: "merge"` in that machine's highest-priority source.